`dialogExpiry` is a Claude Code setting that adjusts or disables the deadline on dialogs forwarded to your phone or browser through Remote Control. It requires Claude Code v2.1.224 or later. By default, some forwarded dialogs, such as the model-choice prompt shown after a safety refusal, close after five minutes, and Claude Code continues with the dialog's no-action default. Forwarded permission prompts and `AskUserQuestion` questions are different: they remain open until you answer them.